Two ingredients start a desktop task on the Claude API: a user prompt that calls for interacting with a desktop, and a tool declaration that allows it. "Save a picture of a cat to my desktop." is a suitable prompt. The declaration is a single object in the Messages API `tools` array, and the call needs no beta header. That object names the computer use toolset: `{"type": "computer_toolset_20260801"}`. Claude Opus 4.7, Claude Opus 4.6, Claude Sonnet 4.6 and Claude Opus 4.5 are exceptions, since they support computer use only through `computer_20251124`, which does require a beta header.